**Three ways to share Claude Code skills**

Repository commits, plugins and enterprise managed settings are the three main ways to share skills in Claude Code. Committing skills to a Git repository gives them to everyone who clones that repository. Plugins, published through marketplaces, carry skills across projects and repositories to a broader community. Enterprise managed settings let administrators deploy skills to an entire organization. A PR review skill used by one person is helpful, but sharing it across a whole team standardizes code review.